A stock-photo agency's keyword tagger is a Java service on GKE, its admin tool is C#, and an experimental rewrite is in Rust. An engineer was about to code, three times over, a background loop that swaps Google tokens for Claude API credentials and renews them.

The Anthropic SDKs run that exchange and refresh loop for Workload Identity Federation (WIF) once the right option is supplied. The option is spelled differently in each language:

- Java: `IdentityTokenConfig`
- C#: `IdentityTokenProvider`
- Rust: `.identity_token()`
- Python: `identity_token_provider`
- TypeScript: `identityTokenProvider`
- PHP: `identityProvider`
- Go: `option.WithFederationTokenProvider()`

Where the option takes a token provider, the engineer passes one that returns a fresh Google identity token from the metadata server. The SDK then exchanges it at `POST /v1/oauth/token` and handles the refresh.